Dmitri inherited a supplier tracker at a furniture workshop. Some columns are missing entirely, and others seem to have been set up as the wrong kind. He wonders whether an AI assistant could both add new ones and rework the old ones.

The tracker is in Fibery, a modular work platform where such columns are called fields, and the Fibery plugin for Claude lists tools for both jobs in its marketplace listing. The field-creation tools include:

```
create_primitive_fields
create_relation_fields
create_formula_field
create_multi_select_fields
create_files_fields
```

The field-conversion tools include:

```
convert_date_fields
convert_formula_field
convert_number_fields
convert_relation_fields
convert_select_fields
```

The first group matches his missing columns, and the second covers conversion for date, formula, number, relation and select fields. Dmitri does not need to begin with tool names: the listing says that a user who wants something like a priority field can just ask Claude.